**One bad line in a long list of domains**

Tomasz maintains the list of domains that his university lab permits in the Claude Code sandbox. A colleague added a malformed entry, and Tomasz is about to roll back the whole list by hand.

He doesn't need to on Claude Code v2.1.283 or later. The list is `network.allowedDomains`, inside the `sandbox` block of managed settings, the policy that the organization deploys to developers' machines. For any list in that block outside `credentials`, including `excludedCommands` and `network.allowedDomains`, Claude Code drops only the invalid entry and keeps the others. Tomasz can repair the one line while the remainder stays in force.

Two mistakes cost more. If the value isn't an array at all, or if none of its entries is valid, the list doesn't apply. On versions before v2.1.283, the invalid value makes Claude Code drop every `sandbox` field except `credentials`.